An agency account manager must describe four rivals of a hotel-booking client. Her earlier write-ups were uneven, with pages on one company and two lines on another, which made them hard to compare.

The `competitive-brief` skill in the Marketing plugin of Anthropic's `knowledge-work-plugins` repository applies one profile format to each competitor. A profile has six parts:

1. Company overview
2. Messaging analysis
3. Product/solution positioning
4. Content strategy
5. Strengths
6. Weaknesses

The company overview states what the competitor does as a one-sentence positioning, its target audience, size or stage indicators such as funding and employee count if available, and key recent developments. Since all four rivals get the same six headings, she can read across the profiles part by part. They follow the executive summary in the brief.